# Models and prompt caching in Claude Code on Claude Platform on AWS

Claude Platform on AWS is the Anthropic-operated Claude API with AWS authentication, IAM access control and AWS Marketplace billing. Its model IDs are identical to those of the direct Claude API, so a name such as `claude-opus-4-8` is written the same way in both places.

Claude Code also accepts aliases, which are short names like `opus` that stand in for a full model ID. On Claude Platform on AWS an alias resolves to a default built into Claude Code for that provider. The default can trail the newest release, so `opus` does not necessarily mean the latest Opus model.

For a team deployment, the model IDs should be pinned explicitly. Pinning keeps a new release from shifting every user to a different model at the same moment:

```bash
export ANTHROPIC_DEFAULT_FABLE_MODEL=claude-fable-5
export ANTHROPIC_DEFAULT_OPUS_MODEL=claude-opus-4-8
export ANTHROPIC_DEFAULT_SONNET_MODEL=claude-sonnet-5
export ANTHROPIC_DEFAULT_HAIKU_MODEL=claude-haiku-4-5
```

Prompt caching needs no setup on this provider, because Claude Code enables it automatically. The cache's time to live (TTL) is 5 minutes by default. One variable requests a 1-hour TTL in its place:

```bash
export ENABLE_PROMPT_CACHING_1H=1
```

The longer lifetime has a price, since the API bills writes to a 1-hour cache at a higher rate. A single TTL for everything is not the only option. Claude Code sends some requests outside the main conversation, and you can choose the TTL yourself so that the main conversation and those other requests use different values.